**How much did precision, recall and F1 move in Anthropic's RAG cookbook?**

*I need the before-and-after values, not only the headline accuracy.*

In the recorded run of the Claude Cookbook guide on Retrieval Augmented Generation (RAG), published July 2, 2024, the improved pipeline compared with basic RAG as follows:

| Metric | Basic RAG | Improved |
|---|---|---|
| Average precision | 0.43 | 0.44 |
| Average recall | 0.66 | 0.69 |
| Average F1 score | 0.52 | 0.54 |

Precision rose by 0.01, recall by 0.03 and F1 by 0.02. Keep the models attached if you quote these: Claude 3 Haiku was the generator and Claude 3.5 Sonnet was the judge. A re-run on current models should produce different absolute values.